A version number that has moved on the prior model stops the run. That check happens after the work, as a read-only call, and confirms the original did not change. An earlier read-only call collects the open document's name, document reference, version number and any unsaved changes. Opening the model is left to the user, as a scripted open from the hub is not verified. These steps belong to the Claude for Manufacturing plugin's sequence for adapting a prior model, written up in `adapt-prior-model.md`.